**Our legal team asked whether Resumable Messages is generally available, and our engineers asked whether it changes how we handle tool stops. Short answers?**

It is not generally available. Resumable Messages, the Claude API feature that lets a turn pause and continue later with a token, is in beta and uses the `resumption-2026-10-08` beta header. Anthropic provides it under your existing agreement, such as the Commercial Terms of Service, together with the Beta Services section of the Service Specific Terms.

For the engineers: yes, handling changes. Once a request enables Resumable Messages, its own rules for SDK helpers, client and server tools, message threads and other features take over. Where one of those features describes steps for the same stop, the Resumable Messages rules replace them.